While reading connection logs, the author of a Model Context Protocol (MCP) server sees an older client announce this during initialization:

```json
{
  "capabilities": {
    "elicitation": {}
  }
}
```

He wants to send this client's user to a browser page and cannot tell whether the empty braces mean that everything is supported.

They mean less than that. Elicitation is the client capability that lets servers ask users for input, and MCP proposal SEP-1036 (2025-07-22) gives it two modes: `form`, for in-band structured data, and `url`, for out-of-band interactions at an external URL. For backwards compatibility, the proposal treats an empty elicitation object as equivalent to declaring `form` mode only. This client has therefore not declared `url` mode. A client supporting both would list `"form": {}` and `"url": {}` inside `elicitation`. SEP-1036 records the accepted design, and the current MCP specification is authoritative.